**A recommendation that SEP-2260 tightened**

Before February 2026, a Model Context Protocol (MCP) server answering a POST on the Streamable HTTP transport could emit JSON-RPC requests and notifications ahead of its response, and relating them to the client's request was only recommended. That SHOULD wording belonged to the 2025-11-25 specification. Its lack of an enforced constraint motivated SEP-2260, created 2026-02-16, which raised the requirement to MUST.